An agricultural cooperative's analysts want to try a model that requires data retention in their crop-report drafting tool this month. Their Claude Platform organization has Legacy zero data retention (Legacy ZDR), no exemption so far, and an Enterprise Frontier Safeguards (EFS, in beta) application still under review.

During review, an organization without an existing exemption can use Covered Models, the models that require retention, only with data retention. Because the cooperative has Legacy ZDR, it can turn on 30-day retention for a workspace. In that workspace Anthropic retains prompts and responses.

Approval doesn't reset the setting. The workspace keeps 30-day retention until someone changes it on the Console's Data retention page at https://platform.claude.com/data-controls/retention. If the developer enables it only for the waiting period, she has to return to that page after approval and change it herself.